**Strict tool use and the granularity of streamed input**

Strict tool use (`strict: true` on a tool definition, which makes Claude's inputs follow your JSON Schema) has two streaming patterns in the Claude API. Input may come one parameter at a time, or it may come all at once when the call ends. Requests with a JSON output format get the whole call at the end, and so do requests governed by Inference hooks; these are examples of that pattern. Build the client for both.